"Refusal fallbacks" is the name for configuring another model to serve a request that Claude Fable 5.2 (`claude-fable-5-2`) declines on policy grounds. They exist so that such a request does not have to end at the decline. Nothing enables them automatically: the feature is opt-in, and a refused request with no fallback configured simply stops. For that reason, `claude-fable-5-2` code written with the Claude Go SDK should opt in by default.